**Java getters that lose the `get` prefix and gain an `Optional`**

Reading a timeout, a redirect setting, or a Foundry resource takes two edits when Claude API Java code moves from SDK v2 to v3: the method name drops `get`, and the nullable result becomes an `Optional`. On `RequestOptions`, call `timeout()` for `getTimeout()`, `followRedirects()` for `getFollowRedirects()`, `responseValidation()` for `getResponseValidation()`, `fallbackState()` for `getFallbackState()`, and `openTelemetry()` for `getOpenTelemetry()`. The remaining case is `FoundryBackend`, where `resource()` replaces `getResource()`.

```java
Optional<String> resource = backend.resource();
if (resource.isPresent()) {}
```